Undoing a migration on Claude Sonnet 4.6 or Claude Opus 4.6 postpones the work instead of removing it. After reverting from adaptive thinking to a fixed thinking budget, Claude API requests succeed, but they rely on a setting that is deprecated on both models. Any later move to a Claude 4.7 or later model, such as Claude Opus 5.6, requires dropping it again, because those models reject it with a 400 error. The setting in question is extended thinking: `thinking.type` `"enabled"` together with `budget_tokens`.